# Worked example: Claude Code hooks around a `code-reviewer` subagent

A team has a custom subagent called `code-reviewer` in Claude Code and wants to log its activity with hooks, the handlers that run automatically at lifecycle events.

**Logging when it starts.** `SubagentStart` and `SubagentStop` filter on agent type. Valid values include `general-purpose`, `Explore`, `Plan`, custom agent names, and plugin-scoped names written like `^my-plugin:reviewer$`.

```json
{
  "hooks": {
    "SubagentStart": [
      {
        "matcher": "code-reviewer",
        "hooks": [{ "type": "command", "command": "/path/to/log-start.sh" }]
      }
    ]
  }
}
```

Here `code-reviewer` is an exact string and matches only that agent type.

**Logging its tool calls.** Hooks from settings files, managed policy settings, and plugins also run on a subagent's tool events, such as `PreToolUse` and `PostToolUse`. The team adds a `PostToolUse` group with the exact matcher `Edit|Write` (`Edit, Write` is equivalent). Its script reads `agent_id` and `agent_type` from the input to learn which subagent made the call. A `PreToolUse` group matching `Bash` would see the Bash tool and also Monitor commands, as it would on `PermissionRequest`.

**Deciding where the hooks live.** Subagent frontmatter keeps a hook active only while that subagent is running and shares it in the subagent file. A plugin's `hooks/hooks.json` applies when the plugin is enabled, skill frontmatter travels with the skill file, and managed policy settings reach the whole organization under admin control. The team avoids relying on `~/.claude/settings.json`, because cloud sessions run hooks but don't read that local file.